A developer runs an agent that drafts release notes from a GitHub repository and also calls an external service. He has kept both tokens out of Terraform and sets them by hand, afraid that they would end up in saved records or in build logs.

The Anthropic Terraform provider, which is in beta, handles these two cases with write-only arguments. Terraform passes a write-only value along to the API, and never saves it in state or in plans. Vault credential secrets are write-only, for example `token_wo` and `secret_value_wo` on `anthropic_beta_vault_credential`. A deployment's GitHub repository token is write-only as well.

They are exceptions to the general rule that configured values sit in state as plain text. Write-only also differs from marking a value sensitive, which hides it from plan output yet leaves it in state. He can bring both tokens into Terraform, supplying them from variables declared with `ephemeral = true`.